An IT administrator at a logistics firm is deciding how employees will receive the company's Claude Code plugin catalog. Every entry in it points to a folder with a path like `./plugins/formatter`, and she wants to know which delivery methods keep those paths working.

The answer depends on the marketplace source, the object that tells Claude Code where to fetch the marketplace itself. A relative path plugin source resolves only when Claude Code has the marketplace's files. Four marketplace source types give it those files: `github`, `git`, `file`, and `directory`. Any of them suits her catalog as written.

Two types don't. A `settings` marketplace source rejects relative paths outright, and a `url` source fetches only `marketplace.json`, leaving the paths nothing to resolve against.